**Comparison: ads, build-campaign and spotify-ads-request-builder**

Three parts of the Spotify Ads API plugin, which is listed in the Claude plugin marketplace, deal with creating ads or with turning a spoken-style request into API calls. Their descriptions differ in scope and in what they say about drafts, the staged form that a change can take in place of a direct live write.

| Part | Scope | What its description says about drafts |
|---|---|---|
| ads | Lists or gets Spotify Ads API ad sets and ads, and stages their creation or updates | Drafts are the default; direct live writes are used only when explicitly requested |
| build-campaign | Creates a full campaign (campaign, ad sets and ads) from a plain-text description | Prefers the draft workflow for safer creation with batch validation |
| spotify-ads-request-builder | An agent that translates an advertising task described in natural language into Spotify Ads API calls | Drafts are not part of its listed purpose |

The ads component works at the level of ad sets and ads, and it covers reading them as well as creating and updating them. By contrast, build-campaign produces all three levels together, and it does so by parsing natural language into structured API calls.

Translation from natural language also defines spotify-ads-request-builder, but the agent's stated use is framed more broadly than campaign creation. It is meant for cases where the user describes an advertising task in natural language and needs that task expressed as Spotify Ads API calls.